**`session.status_terminated` in a Claude Managed Agents client**

`session.status_terminated` is an event that ends the client's event loop in Claude Managed Agents, Anthropic's hosted agent service. Runtime code that reads a session's event stream breaks as soon as it sees this event. It is one of two break conditions. Its companion is `session.status_idle`, which counts as an exit only when its `stop_reason` is something other than `requires_action`. A loop should test for both, since either one is enough to stop reading.